**Does `targetRevision` take a tag or a hash? Argo CD 3.1+, deploying the Claude Enterprise MCP tunnel chart.**

Use the chart digest that you verified. On Argo CD 3.1 or later, the Application's source looks like this:

```yaml
source:
  repoURL: oci://us-docker.pkg.dev/anthropic-public-registry/charts/tunnel
  path: .
  targetRevision: <chart-digest>
```

Your chart values go in the same `source` block, under `helm.valuesObject`.

A version in `targetRevision` doesn't pin what you checked: Argo CD then deploys whichever chart the registry serves. Keep the digest there, including when you edit the Application later. Releases before 3.1 work differently; they use a source with a `chart` field that accepts only a version.